**Q: Can Claude deal with medical coding and payer rules, or is it just a general chatbot that happens to know some medicine?**

Anthropic's healthcare solutions page presents it as more than a general assistant. Anthropic says Claude understands the complexity of medical coding, payer rules and clinical decisions. In the workflow Anthropic describes, Claude reviews an organization's own records and policies and then shows where each answer came from. On speed, Anthropic's claim is that "work that took days now takes minutes." That time saving is Anthropic's own characterization of Claude's use in healthcare.